Knowledge and Working Memory are two separate properties of an AI model in Claude Academy's AI Capabilities and Limitations course. Knowledge is what the model absorbed during training. Working Memory is what the model is paying attention to right now, namely your prompt, your documents, and your conversation. Of the four properties the course covers, it says Working Memory has the hardest edge.